**What do MCP's moderators do with a conduct report? What if my complaint involves a moderator?**

Community Moderators in the Model Context Protocol (MCP) project triage and respond to Code of Conduct reports, and they escalate serious or complex incidents to the Core Maintainers, the project's technical leadership. They also watch community channels, including Discord and GitHub Discussions, for violations and coordinate with each other so that enforcement is consistent. Moderation actions are recorded, and incident details are kept confidential.

As for your second question, a moderator must recuse from any incident they are party to. An incident of that kind goes directly to the Core Maintainers.